**Q: I built some tools with `createSdkMcpServer()` in the TypeScript Agent SDK. Is there a way to set approval rules for just one of them?**

Yes. The config for an in-process MCP server, `McpSdkServerConfigWithInstance`, takes an optional `tools` list of `McpServerToolPolicy` entries. Each entry names one of the server's tools and sets the permission policy for calls to it. Spread the object that `createSdkMcpServer()` returns and add the list beside it, since the function's own `tools` option accepts tool definitions and not policies:

```typescript
mcpServers: {
  records: {
    ...records,
    tools: [{ name: "delete_record", permission_policy: "always_ask" as const }]
  }
}
```

Here `records` is the value that `createSdkMcpServer()` returned. The policy list needs Agent SDK v0.3.301 or later and Claude Code v2.1.301 or later.